**Strip the old reasoning myself or have the API drop it: does either choice save Claude's thinking?**

Neither does. On models with preserved thinking, such as Claude Fable 5.1, thinking in turns kept after your own summary, a cut, or a pause after compaction at a token threshold fails the prefix check, the test that matches thinking blocks to their conversation. You can still send those turns to the Claude API in two ways:

- Delete their `thinking` and `redacted_thinking` blocks and leave all other blocks in place.
- Set `thinking.block_binding.prefix_mismatch_behavior` to `"drop_block"` on every request that contains them. This setting needs the `thinking-binding-controls-2026-08-01` beta header.

In both cases Claude sees the turns minus that thinking, and output tokens may rise. The difference is whether you edit the history or set a field on each request.